**Q: My understanding is that blocked NCRs stay visible among the open items on the claude-for-manufacturing Quality Register page instead of going somewhere separate. Do I have that right?**

Yes. On the Quality Register page of the claude-for-manufacturing plugin, a row whose `status` is `blocked` is listed with the open items. It carries the pill *blocked* and the reason "no locatable requirement". Under the quality register record contract, `blocked` is the status for a nonconformance report (NCR) whose requirement could not be located. In that situation the row's `requirement_cited` field, which normally holds one line giving the document and locator, is null.